A personal data export by a member of a Claude organization covers that user's own chats. It does not include the contents of uploaded files. This kind of export becomes possible when an Owner or Primary Owner turns on "Allow members to export their own data" in Organization settings > Data and privacy.